**Anatomy of the history-editing 400 message**

The history-editing 400 on the Claude API, raised when a conversation changed after a thinking block was produced, reads:

```
messages.N.content.M: Invalid `signature` in `thinking` block. The block is bound to a different conversation. Remove the block, or set `thinking.block_binding.prefix_mismatch_behavior` to "drop_block".
```

The `messages.N.content.M` prefix locates the block, and the last sentence offers two remedies. A sentence naming the beta header follows if the request lacked that header, and another may name the first message that changed. Removal by hand has to include later thinking blocks as well.